Four tools that each return one fact about a project leave Claude guessing which of them a question needs, and rewriting their descriptions can't do much about that overlap. A developer on the Claude Messages API can replace such tools with a single one, such as `lookup_project_status`, whose `fields` parameter states which facts to return. Tools with distinct jobs, like one for permits and one for billing, are kept as they are. The technique is to combine overlapping tools into one tool with parameters.